Priya has finished a bug fix for a checkout form late on a Friday. The branch has no pull request yet, and she dreads the usual routine: open one, find someone to look it over, then chase every red check and comment until it can merge.

Claude Code's `/ship` command covers that routine. She types it in her Claude Code session, in her local clone:

```
/ship
```

Because her branch has no pull request, `/ship` opens one. Claude then reviews the change and works on feedback and failing checks to help get it ready to merge. The merge itself stays with Priya.

Her repository is on GitHub, so she needs Claude Code v2.1.333 or later and git 2.38 or later. GitLab, Bitbucket, and Azure DevOps need v2.1.348 or later. The work runs in her session and counts toward her plan's usage or API billing.